# Comparison: Writing `autoMode.environment` by Hand or With `/auto-mode-setup`

In Claude Code, auto mode relies on a classifier, and the classifier is told about trusted resources through `autoMode.environment` entries. Three kinds of resource are named in them: repos, buckets, and domains. A user can arrive at these entries in two ways.

| | By hand | With `/auto-mode-setup` |
|---|---|---|
| Who drafts the entries | The user | The guided setup |
| The user's part | Writing each entry | Accepting the draft |
| Who writes them out | The user | Claude Code, to `~/.claude/settings.json` |
| What the entries tell the classifier | Trusted repos, buckets, and domains | Trusted repos, buckets, and domains |

The purpose of the entries is identical on both routes. The difference lies in the work involved. On the manual route, the user composes every entry. On the guided route, the command produces a draft, and Claude Code saves it to `~/.claude/settings.json` when the user accepts it. Anthropic's changelog says this "saves writing those entries by hand."

Availability of the guided route was the subject of an entry in Anthropic's Claude changelog, titled "/auto-mode-setup is now supported on Amazon Bedrock, Google Cloud, and Microsoft Foundry." With that announcement, users whose Claude Code sessions run on any of those three platforms gained the option in the right-hand column. An engineer working in a Microsoft Foundry session, for example, can run `/auto-mode-setup`, accept its draft of trusted repos, buckets, and domains, and have Claude Code record it in the settings file.